**Question:** What's the minimal Python needed to respond when Claude calls `tool_search` in the Cookbook's embeddings setup?

**Answer:** Two steps: run the search, then convert each hit to a reference. This is the `handle_tool_search` handler from the Claude Cookbook recipe "Tool search with embeddings" (November 24, 2025), without its print statements:

```python
def handle_tool_search(query: str, top_k: int = 5) -> list[dict[str, Any]]:
    results = search_tools(query, top_k=top_k)
    tool_references = [
        {"type": "tool_reference", "tool_name": result["tool"]["name"]} for result in results
    ]
    return tool_references
```

`search_tools` is the recipe's semantic search function. It returns dictionaries that hold a tool definition under `"tool"` and a score under `"similarity_score"`. The list comprehension reads each tool's name and wraps it in a `tool_reference` content block, which identifies a discovered tool by name. `top_k` defaults to 5 and is passed straight to the search.